**When an older Claude Code login token lacks a newer permission scope**

A token saved by an earlier Claude Code sign-in can predate a permission scope that a more recent feature depends on. Claude Code reports this situation as `OAuth token does not meet scope requirement: user:profile`. Recovery takes one command, `/login`, which obtains a token with the scopes currently in use. There is no need to log out before running it.